# Organization level or workspace level? Sorting tasks on Claude Platform on AWS

An organization on Claude Platform on AWS holds workspaces, each bound to one AWS region. Knowing which level a task belongs to tells you where to look and what to supply.

## Organization level

- **Creating and listing workspaces with the Admin API.** Both calls act on the organization. A new workspace is bound to the region of the endpoint used to create it.
- **Registering an AWS KMS key.** On the Claude Console's Data retention page (`platform.claude.com/data-controls/retention`), the **Encryption keys** section shows while **Organization** is selected in the top dropdown menu. Registration needs the Admin role.
- **The HIPAA compliance card.** It sits on that same page, for the Admin role in organizations with an active private offer.

## Workspace level

- **Getting, updating, or archiving a workspace with the Admin API.** The workspace ID goes in the URL path.
- **Attaching a registered key.** On Data retention, switch the dropdown menu to the workspace and pick the key under **Encryption key**.
- **Rollups.** Usage, quotas, cost, files, batches, and Skills are grouped by workspace. Since a workspace has one region, the Claude Console gives per-region breakdowns.

None of the Admin API workspace endpoints, at either level, requires the `anthropic-workspace-id` header that inference and resource requests carry.

## Where spending appears

For detail, use the Claude Console's **Cost** page, which divides costs by model and workspace. AWS Cost Explorer presents the aggregated Claude Consumption Unit (CCU) line item, and AWS Marketplace manages invoicing.